**Privacy question about my Claude Enterprise account. Who do I ask?**

Contact your organization's account owner, or owners if it has several. Anthropic encourages members to bring questions about data privacy in a Claude for Work plan account to them, and that holds for the Team plan as well as Enterprise.

One role inside the organization is especially relevant. The designated Primary Owner manages your Work account and all its associated data, and can request access to your user data through data exports. Those exports may contain your conversations with Claude, uploaded files and usage patterns.